A developer on an events team is sketching a Linux service for virtual workshops. She needs to hear about things happening in a Zoom session, check whether her client is still connected to one, and reach features such as audio.

All of that starts on the top-level object. The Zoom plugin's video-sdk skill, in Anthropic's knowledge-work-plugins repository, lists these among the key methods of the `IZoomVideoSDK` singleton in the Zoom Video SDK for Linux. `addListener()` and `removeListener()` register event callbacks. `isInSession()` checks whether the client is currently in a session. `getSessionInfo()` gives access to the session, and the `get*Helper()` methods give access to the feature helpers, the objects that control the local user's own streams and actions:

```cpp
IZoomVideoSDKSession* session = video_sdk_obj->getSessionInfo();
IZoomVideoSDKAudioHelper* audio = video_sdk_obj->getAudioHelper();
```

The session and the helpers both sit at Level 2 of the SDK's hierarchy.